**Claude Code sessions that open with one very large prompt**

Consider a Claude Code session in which a huge first message makes up most of the conversation. When such a session grew too long and had to be summarized, the opening message used to be left out of the summary. The release of September 23, 2026, Claude Code 2.1.281, gave that first prompt a summary of its own instead. The release notes listed this as an improvement to "Prompt is too long" recovery.